**`system.message` is excluded from `initial_events`**

`system.message`, the event that appends system-level context to a Claude Managed Agents session, is not accepted in `initial_events`, the array of events sent with CreateSession (beta, header `managed-agents-2026-04-01`). Tool-result kinds such as `user.custom_tool_result` are excluded as well. Only `user.message` and `user.define_outcome` are valid there. The following array is not accepted at creation:

```json
"initial_events": [
  { "type": "system.message", "content": [{ "type": "text", "text": "Be brief." }] }
]
```